Tom, a financial analyst, usually sends his sales review as a bundle: one document with commentary and a folder of chart images made elsewhere. Readers flip between files to match a paragraph with its graph, and several admit that they skip the graphs entirely.

Claude can generate charts and graphs directly from a user's numbers and embed them in the report. Trends and comparisons are then visible right in the document, with no switching to separate files.

Working in Claude.ai, Tom has Claude pull the quarter's figures from his connected CRM and names the visuals he wants, such as a month-by-month revenue trend chart and a bar chart comparing the Enterprise, Mid-Market and SMB segments. He adds that the charts should be embedded PNGs that integrate into the layout instead of looking pasted in. Claude builds them from the data and places them in the report.